**Indirect prompt injection through Claude tool output**

Indirect prompt injection is an attack in which instructions reach Claude inside tool output. It can happen with any tool on the Claude Messages API, whether or not the tool's result is delivered late through async tools. Tool output can carry text from sources outside the developer's control, such as a ticket, an email, a build log, or a fetched page. An attacker who can influence that text might embed instructions in it that try to redirect Claude.